# Worked Example: Checking a Clinical Trial Investigator with Claude's NPI Registry Connector

A clinical research coordinator knows a US investigator's name and state but not her National Provider Identifier (NPI). The coordinator wants to see the investigator's credentials and specialty in the CMS NPPES registry.

**Step 1: Connect.** As an individual Claude user, the coordinator opens Settings > Connectors, finds "NPI Registry" and clicks "Connect".

**Step 2: Find the provider.** The coordinator writes:

> I have a clinical trial investigator named Dr. Sarah Johnson in Minnesota. Can you find her NPI and verify her credentials?

A name plus a state is a query that the connector's `npi_search` tool can handle. It combines first/last name, organization name, city, state, ZIP and specialty/taxonomy descriptions, and it supports wildcards and name alias expansion.

**Step 3: Read the record.** With an NPI in hand, the `npi_lookup` tool retrieves the complete record. It includes credentials such as MD, DO, RN or PA-C, primary specialty/taxonomy codes, state license numbers, practice addresses, phone numbers and enumeration status.

**Step 4: Confirm the license elsewhere.** The record does not prove that Dr. Johnson is licensed. CMS warns that issuing an NPI does not ensure or validate that a provider is licensed or credentialed, and any license number or state on the record is what she reported. The coordinator checks with the state licensing board to learn whether the license is active.

When the number is already known, as before onboarding, contracting or a referral, the coordinator can begin with a prompt like "Validate NPI 1043248818 and show me their credentials and specialty".